Five minutes is the default limit that matters when a model gateway buffers a streamed reply for a self-hosted Claude Managed Agents server. Say the gateway holds a long answer for seven minutes. The server tries again and keeps trying until the turn ends in failure, and billing might apply to every one of those attempts. Disabling the buffering, or streaming itself when buffering has to stay, addresses the problem. The setting behind the five-minute figure is `limits.stream_idle_timeout`.